# Choosing a baseline for an Agent Skills eval

Structured evaluations (evals) show whether an Agent Skill is reliable on varied prompts and edge cases and whether it beats having no skill, and they give the author a feedback loop for systematic improvement. Each test case's with-skill result is compared against a second run, the baseline. Which baseline fits depends on the situation.

**To find out whether the skill helps at all, use no skill.** A with-skill run is given the skill path, the test prompt, any input files and an output directory such as `csv-analyzer-workspace/iteration-1/eval-top-months-chart/with_skill/outputs/`. The baseline receives the same prompt with the skill path left out, and it saves to `without_skill/outputs/`. Afterward, `with_skill/` and `without_skill/` each hold `outputs/` for the files the run produced, `timing.json` for tokens and duration, and `grading.json` for the results of assertions (pass/fail checks). Aggregated statistics go in `benchmark.json`, located at the `iteration-N/` level.

**To improve a skill that already exists, use its previous version.** The copy has to be made before any editing begins:

```
cp -r <skill-path> <workspace>/skill-snapshot/
```

The baseline run then points at the snapshot, and its results are saved to `old_skill/outputs/` in place of `without_skill/`.

| Goal | Skill given to the baseline run | Baseline saves to |
|---|---|---|
| Compare against no skill | none | `without_skill/outputs/` |
| Improve an existing skill | `<workspace>/skill-snapshot/` | `old_skill/outputs/` |